# How Claude interprets a refusal from an MCP server

An MCP server connected to Claude can use lazy authentication, in which public tools work anonymously and OAuth is deferred until a protected tool is called. The server's only way to request sign-in is the HTTP response it gives to that protected call, and Claude distinguishes four kinds of refusal.

| Response | What Claude does |
|---|---|
| `401` with a `WWW-Authenticate` header | Pauses the call, runs OAuth sign-in, retries the call |
| `403` with `WWW-Authenticate: Bearer error="insufficient_scope"` | Re-authenticates the user for scope step-up |
| Any other `403` | Surfaces a terminal error |
| `200` with `isError: true` in the result | Passes the error text to the model as the tool result; no prompt |

The last row catches many servers out. A result saying "Please sign in" looks like a request for authentication to a human reader, yet Claude regards it as an ordinary tool failure and moves on. Scope step-up, in the second row, means asking a signed-in user to authorize scopes that their token lacks.

A `401` also starts discovery, since Claude has nothing about the server hard-coded. The challenge looks like this:

```http
HTTP/1.1 401 Unauthorized
WWW-Authenticate: Bearer error="invalid_token", error_description="Authentication required for this tool", resource_metadata="https://example.com/.well-known/oauth-protected-resource/mcp", scope="orders:read"
```

Claude fetches the `resource_metadata` URL and receives the protected resource metadata, a small RFC 9728 JSON document. It names the MCP endpoint as the `resource` and lists the authorization server that issues tokens for it. From there Claude retrieves that authorization server's RFC 8414 metadata, which gives the locations of the `/authorize` and `/token` endpoints.